A platform engineer who has just inherited her company's Claude setup wants a map of everything she can script for the organization's accounts before she writes any tooling. The answer is the group of Service Accounts endpoints in the beta organization part of the Claude API reference. All of them share one base path, `/v1/organizations/service_accounts`. Five operations act on the accounts themselves: create, list, get, update and archive. Three more manage an account's workspaces: add, list and remove.

```
POST   /v1/organizations/service_accounts
GET    /v1/organizations/service_accounts
GET    /v1/organizations/service_accounts/{service_account_id}
POST   /v1/organizations/service_accounts/{service_account_id}
POST   /v1/organizations/service_accounts/{service_account_id}/archive
POST   /v1/organizations/service_accounts/{service_account_id}/workspaces
GET    /v1/organizations/service_accounts/{service_account_id}/workspaces
DELETE /v1/organizations/service_accounts/{service_account_id}/workspaces/{workspace_id}
```

Each of the eight calls needs an OAuth access token carrying the `org:admin` scope, and none of them accepts an Admin API key.